**`model_context_window_exceeded` compared with `max_tokens`**

`model_context_window_exceeded` and `max_tokens` both mark truncated output from the Claude Messages API, but they point to different limits. The first means that generation filled the model's context window before the request's `max_tokens` value was reached. The response remains valid, only limited by the window. This lets a developer request the maximum possible tokens without knowing the exact input size. Claude 4.5 and later models can return the value, and earlier models need the `model-context-window-exceeded-2025-08-26` beta header.